Investor relations appears among the back-office seats in Anthropic's guide "The AI investment firm", which shows for each function what Claude takes on and what people keep. Questionnaires, letters and meeting prep are the work that Claude takes on at this seat. Investor relationships and messaging stay with the team, according to the guide.